Vanta saw internal use of AI tools rise alongside its work with Claude. The trust management company's Claude case study gives two figures. Developer adoption of AI tools inside Vanta expanded by 113% in 2 months, and the team's Slack channel for AI experimentation grew from 30 to more than 130. The case study attributes the internal adoption to Vanta's success with Claude.